**Restricting a Bedrock role to one GitHub repository**

A subject condition like `repo:your-org/your-repo:*` in an IAM role's trust policy limits that role to a single repository. Claude Code GitHub Actions uses such a role to reach Amazon Bedrock. The role is set up as a web identity trusted by a GitHub OpenID Connect (OIDC) identity provider, which is added in AWS with `sts.amazonaws.com` as the audience and `https://token.actions.githubusercontent.com` as the provider URL. The role's ARN goes into a repository secret named `AWS_ROLE_TO_ASSUME`.